# Content block deltas in Claude Messages API streams

A streamed Claude response builds its `content` array in pieces. The event that carries a piece is `content_block_delta`. Two of its fields do the work: `index` identifies the content block being updated, and `delta` describes the update, with a `type` of its own.

## Text

A `text` block grows through `text_delta`. Fragments need not align with word boundaries:

```sse
event: content_block_delta
data: {"type": "content_block_delta","index": 0,"delta": {"type": "text_delta", "text": "ello frien"}}
```

## Tool input

A `tool_use` block, which represents a tool call, receives `input_json_delta` updates to its `input` field. The payload sits in `partial_json` and is an incomplete JSON string such as `{"location": "San Fra`. Strings are used to make the stream as granular as possible. In the final message, `tool_use.input` is an object in every case.

## Thinking and signatures

With thinking, a block receives two kinds of delta. `thinking_delta` supplies text for the `thinking` field:

```sse
event: content_block_delta
data: {"type": "content_block_delta", "index": 0, "delta": {"type": "thinking_delta", "thinking": "I need to find the GCD of 1071 and 462 using the Euclidean algorithm.\n\n1071 = 2 × 462 + 147"}}
```

A `signature_delta` then arrives right before the block's `content_block_stop`. Its `signature` lets the API check the integrity of the thinking block.

## Summary

| Delta type | Payload field | Applies to |
|---|---|---|
| `text_delta` | `text` | Text blocks |
| `input_json_delta` | `partial_json` | `tool_use` blocks |
| `thinking_delta` | `thinking` | Thinking blocks |
| `signature_delta` | `signature` | Thinking blocks |

All four share the single event type `content_block_delta`. The set of event types around it is open to growth: the versioning policy permits Anthropic to add new ones, so a parser should tolerate an event type it does not recognize.